After an afternoon of work, a developer at a furniture retailer has a tool server, a worker agent and a lifecycle callback sitting in separate variables, and he needs one place to combine them. In the Claude Agent SDK for Python, that place is `ClaudeAgentOptions`.

```python
from claude_agent_sdk import ClaudeAgentOptions

options = ClaudeAgentOptions(
    model="claude-sonnet-4-6",
    system_prompt="You are a furniture store assistant.",
    mcp_servers={"myserver": my_server},
    allowed_tools=["mcp__myserver__tool_name", "Task"],
    agents={"researcher": researcher},
    hooks={"UserPromptSubmit": [matcher]},
    permission_mode="bypassPermissions",
)
```

`model` selects the model and `system_prompt` sets the agent's instructions. `mcp_servers` holds the bundled custom tools, and `allowed_tools` lists tools by name. `agents` registers sub-agents, and `hooks` maps event names to lists of hook matchers. `permission_mode` is shown with the example value `"bypassPermissions"`. The finished object is passed to `ClaudeSDKClient(options=options)`.